A tabletop-campaign companion app keeps one note per character. During a game night, the agent retires a fallen wizard by deleting his note and writes a new one for the replacement ranger. The host is then shut down politely. Next week, both characters are in the notes.

This is expected on a self-hosted worker for Claude Managed Agents (beta), the process that runs sessions on your own infrastructure. When the worker is canceled mid-session and memory stores are attached, it still uploads new and changed files, which is how the ranger was saved, and it removes the local store directories. It sends no deletions. A memory that the agent deleted therefore stays in the store unless an earlier sync had already deleted it there. The wizard's removal had not synced before the cancel, so his note survived.